# Code review: a Ruby script for beta Files and Skills, written before SDK 1.67.0

The pull request raises anthropic-sdk-ruby to 1.67.0 (2026-08-27) and leaves this code alone. Here `client` is the SDK client and `skill_args` holds the remaining arguments for creating the Skill.

```ruby
first  = client.beta.files.list
second = client.beta.files.list(after_id: first.last_id)

client.beta.skills.create(display_title: "Invoices", **skill_args)
client.beta.skills.delete(skill_id)
```

**Lines 1 and 2.** In 1.67.0, `client.beta.files.list` switched from `Anthropic::Internal::Page` (`data`, `has_more`, `first_id`, `last_id`) to `Anthropic::Internal::PageCursor` (`data`, `next_page_`). The `before_id:` and `after_id:` arguments were replaced by `page:` and `ids:`. Since the script wants every file, `auto_paging_each` is the simpler fix, and it did not change.

**The create call.** The keyword became `display_name`. The `BetaSkill` object made the same move from `display_title`, and `latest_version` became `latest_version_id`.

**The delete call.** It still runs, with a wider effect: from 1.67.0 it deletes the Skill with all of its versions, where it used to refuse if any version remained. Its result is an `Anthropic::Beta::BetaDeletedSkill`, no longer an `Anthropic::Models::Beta::SkillDeleteResponse`. Please confirm that full deletion is intended.

```ruby
client.beta.files.list.auto_paging_each { |file| p file }

client.beta.skills.create(display_name: "Invoices", **skill_args)
client.beta.skills.delete(skill_id) # also deletes all versions
```

**Background for the author.** These changes came from one decision: the beta resources dropped the `files-api-2025-04-14` and `skills-2025-10-02` headers and adopted the shapes of `client.files` and `client.skills`, keeping `Beta`-prefixed class names under `Anthropic::Beta`. The older shapes are still served to raw HTTP requests that send those headers.